The FiftyOne plugin in the Claude plugin marketplace offers, among its core data skills, a dataset curation pipeline that runs in 8 phases. The pipeline covers quality checks, duplicate removal, class balance analysis, annotation audits and train/val/test splitting. It works with FiftyOne, the open-source platform by Voxel51 for building datasets and computer vision models.